To find out how many lines of code a particular teammate has accepted from Claude Code this month, search for that user in the per-member list, where each email address appears with its current-month total. For a copy of the figures as a file, the "Export" button produces a CSV of email addresses and total lines of code. Both options belong to the individual usage view on the Usage tab of Claude Code analytics.